An old Admin API key stays in place until its replacement is proven to work. During replacement, you switch your program to the new key and check that the program's calls succeed, and only then delete the old key. The order holds for both kinds: the Console Admin API key of a Claude Console organization and the Enterprise Admin API key of a Claude Enterprise organization.